Tobias administers databases for a logistics firm that runs on Google Cloud. A colleague suggested the Data Agent Kit Starter Pack plugin, and he has two doubts. He would rather describe a task in ordinary sentences than memorize commands, and he wants to keep the coding agent he already likes.

The plugin's listing in the Claude marketplace speaks to both points. According to that listing, Data Agent Kit Starter Pack "acts as an expert assistant," and the user directs it with natural language prompts written in their preferred coding agent. Natural language prompts are requests phrased the way a person would speak or write them.

For Tobias, that means installing the plugin and typing what he wants done. He might ask in plain words for a BigQuery SQL notebook, which is one of the tasks the listing names.